# Troubleshooting the Look of LaTeX Course Materials Made with Claude

The entries below apply when you use the Claude app to convert handwritten notes into LaTeX course documents.

**The theorem and example boxes look like plain rectangles.**
Name the package that you want. Tell Claude to use `tcolorbox`, a LaTeX package, for colored theorem and example boxes in place of standard LaTeX rectangles. It gives control over colors, borders, rounded corners and spacing, and that control produces a polished, publisher-quality look.

**The whole document looks like default output.**
Change how you frame the request. "Create a LaTeX document" sets no design goal. Try "design this like a premium calculus textbook from a major publisher" or "match the visual sophistication of Stewart's Calculus."

**The pages are correct but need more design elements.**
Ask for them in a follow-up prompt. Claude can add margin notes, visual hierarchies and call-out boxes. For example:

```
Add margin notes with key insights, a visual table of contents at
the chapter start, and use different shading for 'Quick Check' boxes
where students can test understanding before moving forward.
```

**Chapter 2 doesn't match chapter 1.**
For multi-chapter work, create a Project, which maintains context across conversations. Within it, Claude remembers your visual preferences, theorem numbering scheme, color choices and formatting standards, so that the chapters stay consistent with one another.